Security Guidance is a plugin listed in the Claude plugin marketplace, at claude.com/marketplace/plugins/security-guidance. Its job is security review for Claude-generated code. The listing describes it as a security reminder hook that automatically warns about potential security vulnerabilities when Claude edits files, and the page offers an install option along with a link for viewing the plugin's source.